**Both active CAs on our Claude Enterprise MCP tunnel turned out to be in use, and we need room. What now?**

Revoke nothing. An Owner compares your list of in-use certificate authorities (CAs) with the CAs under **Certificates** that aren't revoked. A CA absent from your list gets revoked by the Owner, and when each one is on the list, none does.

To make room in your situation, remove a cluster or host whose CA no other install shares. If no cluster or host fits that description, or the tunnel has just one install, contact your Anthropic account team. These steps cover a research preview tunnel only on release 3.0.0 or later.